One string appears twice in a signed request to Claude Platform on AWS, the Claude API service that Anthropic operates through AWS. It opens the hostname in the endpoint pattern `https://aws-external-anthropic.{region}.api.aws/v1/...`, and it is the service name under which the request is signed with AWS SigV4. A developer who knows the endpoint can therefore read the signing name straight from it: `aws-external-anthropic`.